**The quality convention line in `daily-production-report`**

On every run, the Claude for Manufacturing plugin's `daily-production-report` skill prints a line under the OEE (overall equipment effectiveness) table saying how the quality component was calculated. The line reads "quality = good ÷ (good + scrap)". Only when the export has no rework column does it continue with "no rework column, so first-pass yield could not be applied." Where the export does carry rework, quality is first-pass yield, good ÷ (good + scrap + rework), and the line says that instead. The no-rework caveat is never printed against an export that has the column.